**Credential-looking names and MCP header commands**

An environment variable called `MY_REGISTRY_TOKEN` matches a pattern Claude Code treats as a credential, as does `ANTHROPIC_API_KEY`: names with parts like `TOKEN`, `SECRET`, `PASSWORD`, `KEY` or `AUTH`, uppercase or lowercase. `ANTHROPIC_CUSTOM_HEADERS` doesn't fit the pattern but belongs to a fixed list handled the same way. Git's `GIT_CONFIG_KEY_<n>` variables contain `KEY` yet are spared. All the others are taken out of the environment before Claude Code runs a repository- or plugin-supplied `headersHelper`, the shell command that returns headers for an MCP server.